**The all-off run in the guided demo**

With every switch in `config.py` turned off, the Python agent in the guided demo of Anthropic's Agent SDK workshop (`anthropics/agent-sdk-workshop`) has only a system prompt and chat to prepare its company briefing. Looking things up, delegating to specialists and remembering between runs all arrive later, through `ENABLE_TOOLS`, `ENABLE_SUBAGENTS` and `ENABLE_MEMORY`. This first of the four runs serves as the baseline and is called Stage 0.